Opportunity, share capture and financial impact are the three paragraph topics for a pillar of an investment thesis, which begins with a key statistic. Sizing the opportunity means current market size, growth drivers and positioning. The case for winning share rests on competitive advantages, go-to-market strategy and early traction or proof points. Financial impact addresses revenue opportunity, margin profile and timeline. The Equity Research Initiation Report Template in the initiating-coverage skill of Anthropic's anthropics/financial-services repository prescribes this structure.